A developer at a concert ticketing platform has a first prompt that asks Claude to label support messages as refund requests, venue questions, or account problems. She has tested it by reading a handful of outputs and wants fuller sample code, plus a real method for measuring whether the labels are right.

Anthropic's classification recipe covers both needs. It provides more example code and detailed evaluation guidance for classification tasks such as ticket routing with Claude, and it is available at:

https://platform.claude.com/cookbook/capabilities-classification-guide

The recipe also details an approach for highly variable tickets: using a vector database to run similarity searches over a dataset of examples and retrieve the most relevant ones for a given query. That approach has been shown to improve performance from 71 percent accuracy to 93 percent accuracy.